**Compatibility tables for the text editor tool, with reading notes**

Whether the text editor tool (the Anthropic-defined tool through which Claude views and modifies text files) is available depends on the model and the platform. Both lists follow, grouped for lookup.

| Family | Supported model IDs |
|---|---|
| Opus | `claude-opus-5-6`, `claude-opus-5-5`, `claude-opus-5`, `claude-opus-4-8`, `claude-opus-4-7`, `claude-opus-4-6`, `claude-opus-4-5-20251101` |
| Sonnet | `claude-sonnet-5-6`, `claude-sonnet-5-5`, `claude-sonnet-5`, `claude-sonnet-4-6` |
| Haiku | `claude-haiku-5-5`, `claude-haiku-4-5-20251001` |
| Fable | `claude-fable-5-2`, `claude-fable-5-1`, `claude-fable-5` |
| Mythos | `claude-mythos-5-2`, `claude-mythos-5-1`, `claude-mythos-5`, `claude-mythos-preview` |

Six of these IDs belong to the Claude 4 series: four Opus models, one Sonnet and one Haiku. Two of the six carry a date suffix, `claude-opus-4-5-20251101` and `claude-haiku-4-5-20251001`. The other fourteen are the 5-series IDs across all five families plus `claude-mythos-preview`.

| Platform | Status |
|---|---|
| Claude API | stable |
| Amazon Bedrock | stable |
| Amazon Bedrock (bedrock-runtime) | stable |
| Claude Platform on AWS | stable |
| Claude Models on Google Cloud (Anthropic managed) | stable |
| Claude Models on Google Cloud (Google managed) | stable |
| Microsoft Foundry | stable |

None of the seven platforms lists the tool as beta. Amazon Bedrock appears twice because its bedrock-runtime form is a separate entry, and Google Cloud appears twice because both management arrangements are covered.

One further property sits outside the tables. The tool is eligible for zero data retention (ZDR). That eligibility carries an exception: restrictions apply to Covered Models. The tool is also client-side, meaning that it runs in the developer's own environment.